**Q: HS256-signed JWT for Anthropic Workload Identity Federation: supported?**

No. The `assertion`, meaning the JWT from your identity provider that you exchange for an Anthropic access token, must be signed asymmetrically. Anthropic rejects the HMAC algorithms `HS256`, `HS384` and `HS512`, and it rejects `none`.

The accepted algorithms come from the RSA and ECDSA families:

- ES256, ES384, ES512
- RS256, RS384, RS512
- PS256, PS384, PS512

After switching algorithms, look at the JWT header too. It needs a key ID, `kid`, that matches a key in the issuer's JSON Web Key Set (JWKS). A token with no `kid` is rejected even when it uses one of those nine algorithms.